Running code, starting a development server and generating a live preview URL are all tasks for which Blaxel cloud sandboxes can be created. These sandboxes are microVMs, meaning micro virtual machines. Within the Blaxel plugin, which Claude's plugin marketplace lists, the skill meant for creating such sandboxes is the SDK one, blaxel-sdk.